A pull request at a payroll-software company proposes a quick cure for a failing connection between Claude and an internal timesheet MCP server: allow every address with `0.0.0.0/0`. The proxy in the Claude Enterprise MCP tunnel stack, `mcp-proxy`, had been logging `IP validation failed` for that server.

The reviewer should reject it. IP validation is how the proxy protects against server-side request forgery, and opening the list to `0.0.0.0/0` removes that protection, as does `disable_ip_validation`.

The better response starts with a question: is the rejected address legitimate? One in a Kubernetes Service range outside RFC 1918 private space is an example of a legitimate case. If it is, leave IP validation on and add the narrowest range that covers it to `upstream.allowed_ips`, keeping the private ranges that other servers use, since the list replaces the defaults. If it isn't, don't allow it.